**Anthropic's Verification Portal says "Account limit reached", but my org has only linked four AWS accounts. Why?**

A shared limit could explain it. By default, you can link 10 accounts on each cloud to use Anthropic programs with Claude, and the portal shows "Account limit reached" after that. Organizations that are linked together in the Verification Portal share the limit instead of getting 10 each.

If your organization is linked with another one that has six AWS accounts linked, your four bring the total to 10. The count is per cloud, so AWS accounts, Google Cloud projects, and Azure subscriptions are each measured against their own default of 10.